`Claude Code couldn't check the claude.ai connector directory` does not stop `claude mcp add --web`, the Claude Code command that adds a remote Model Context Protocol (MCP) server to your claude.ai account as a connector. The command continues and prints a link that opens the custom connector form. It does so even when the server is listed in the directory. Check the name and the address on the form before you add the connector.